After updating on 2026-10-20, Claude Desktop users in third-party (3P) deployments could start sessions from saved folders and SSH hosts, group the sidebar by environment, use the session rail, and use the pickers below the message box. They still had no Remote Control, voice input, Anthropic-hosted cloud environments, or worktrees for extra folders. This set of changes was the new Code tab, delivered to third-party deployments in v3.1623.0.